Evicting a pull request from the front of a merge queue is a human's action in Anthropic's On-Call Kit; Claude's part is to propose it. The proposal fits one pattern: the queue keeps growing, almost nothing merges, and the PR at the head fails the same required check over and over. That usually indicates a single blocking PR rather than a systemic stall, and after eviction the backlog should clear at its normal pace. The kit's fictional merge-queue triage example calls this a stuck head and records it as seen 3×.